Lars leads an agency's account team and wants to know what share of calls with Claude's note-taker were client calls rather than staff meetings. His current method is opening calendars one by one.

The Compliance API activity feed (`GET /v1/compliance/activities`) already reports this per run. Each `meeting_assistant_started` activity, recorded when the Claude Meetings assistant was started for a meeting on a member's behalf, carries `invite_audience`: what the calendar invitation said about who was invited. Its values are `verified_internal`, `has_external`, `unknown`, `not_checked` and `unspecified`.

Lars filters with `activity_types[]=meeting_assistant_started` and groups the records by `invite_audience`. He keeps `unknown`, `not_checked` and `unspecified` in their own groups instead of folding them into either side. The field describes the invitation, so it reflects who was invited rather than who actually joined the call.